The Introhive MCP Server has a single tool shown in its Claude marketplace listing on claude.com. Under the heading "Tools," the listing gives this name:

```
ask_introhive
```

No other tool appears in that list. The server itself is purpose-built for professional services firms and, by Introhive's description, gives Claude real-time access to a firm's collective relationship network.